**Q: Since `AnthropicAws` accepts an `authToken`, I take it the client sends that token with its requests? Also, what does `apiKey: null` do?**

It doesn't send the token. In the Anthropic TypeScript SDK, the `AnthropicAws` platform client takes an `authToken`, which the environment helpers pass, but it signs instead of sending it.

On the second question, the CLAUDE.md of anthropic-sdk-typescript gives a rule for the platform clients, which are the packages under `packages/{aws,bedrock,foundry,google-cloud,vertex}-sdk`. With `apiKey: null`, a platform client never reads the platform's key variable.